**Q: I keep noticing missing instructions mid-session in Claude Code, then forget to add them to CLAUDE.md. Can that be automated?**

A `Stop` hook suits this. When Claude finishes responding, the hook receives the path to the session transcript. A script you attach can review that session and propose CLAUDE.md updates while the gap it exposed is still fresh.

Suppose a session in `packages/api/` stalled because nobody had written down that `.env.example` must be copied to `.env` before running tests. The script could propose adding that line to `packages/api/CLAUDE.md`. Since CLAUDE.md files are committed for teammates to inherit, review the resulting edit in a pull request like any other documentation change.